**Q: My scheduled task in Claude Cowork finished, but it skipped one of my connector tools. Why would it do that?**

Check whether that connector tool is set to "Always ask," the setting that has Claude ask you before using the tool. When a Claude Cowork scheduled task uses a tool with that setting, there are two possible outcomes: the task may wait for your answer, or it may finish without the tool. What you saw matches the second one. If a scheduled task seems to be stalled instead, the same setting could be the cause, because it may be waiting on your reply.